Turning a GitHub issue into a running agent takes two GitHub Actions workflows in riv2025-long-horizon-coding-agent-demo, Anthropic's archived and unmaintained project from the AWS re:Invent 2025 demo. A 🚀 reaction on the issue is the trigger, and a job running on a cron schedule picks it up. The issue's number, title and body then travel, along with a session ID, as a JSON payload to AWS Bedrock AgentCore, the container runtime. Detection belongs to `issue-poller.yml`, while the invocation is made by `agent-builder.yml` using `invoke_agent.py`.